**Q: When I start a Claude Code cloud session, whose computer actually runs the shell commands? And if we self-host, does Anthropic see nothing?**

By default, a Claude Code cloud session runs its shell commands and file edits in virtual machines that Anthropic manages.

Your organization can route sessions to a self-hosted environment instead, and those sessions run on infrastructure your organization controls. Self-hosting changes where execution happens, but it doesn't cut Anthropic out completely: some data stays on your machines and some still goes to Anthropic. So "we control the machines" is accurate for a self-hosted environment, while "nothing leaves our infrastructure" is not.